**Q: We're building an admin screen on Zoom Contact Center where a manager sees someone's skills and queues and can add or remove skills. Which OAuth scopes does that touch?**

Four scopes from the Contact Center Users API, going by the granular scopes reference in the Zoom plugin from Anthropic's knowledge-work-plugins repository:

- List user's skills: `contact_center:read:list_user_skills:admin`
- List user's queues: `contact_center:read:list_user_queues:admin`
- Assign user's skills: `contact_center:write:user_skill:admin`
- Unassign user's skill: `contact_center:delete:user_skill:admin`

Watch the spelling when you copy them. The assign and unassign scopes use the singular `user_skill`, whereas the listing scope uses `list_user_skills`. Adding a skill falls under a write scope and removing one falls under a delete scope.